A sales manager turns on Smart Recording and Meeting Summary in his Zoom account and assumes that nothing else needs granting before an agent in the Zoom plugin for Claude can search his meetings. His colleague did the opposite: she granted permissions but left those settings off.

The plugin's `zoom-mcp` skill says both pieces are needed. Semantic meeting search, meeting assets and recording-content retrieval depend on AI Companion account features, such as Smart Recording and Meeting Summary, for useful results. Those settings are feature prerequisites, and they do not replace the required OAuth scopes. The manager still needs scopes such as `meeting:read:search`, `meeting:read:assets` and `cloud_recording:read:content`. His colleague has the scopes but needs the account features enabled for the results to be useful.